n8n's AI Workflow Builder had two kinds of support from Anthropic during development, according to the Claude customer case study on n8n. Claude's documentation helped the n8n team with specifics such as prompt caching. Anthropic's team also reviewed n8n's implementation to make sure the launch went smoothly from a rate-limiting perspective. The first iteration reached production about two months after the concept.